# Runbook: freeing seats before a new team joins Claude Enterprise

Use this runbook when a Claude Enterprise plan draws members from a finite pool of purchased seats and the pool is nearly used up. It relies on the Admin API's member and invite endpoints.

1. **List the invites** with `GET /v1/organizations/invites`. Creating an invite sends an email, and the invite reads `pending` until the recipient accepts it (`accepted`) or the `expires_at` time set by the server passes (`expired`). People can also join through single sign-on where it is configured, so not every member has an invite behind them.

2. **Count pending invites as occupied seats.** On a finite-seat plan, an invitation nobody has answered still holds a seat. Expired invites have already given theirs back.

3. **Withdraw the stale ones** with `DELETE /v1/organizations/invites/{invite_id}`. Withdrawal works only on `pending` invites, and each one returns a seat to the pool. An invite sent to a mistyped address, or with the wrong role, has to be withdrawn and then created again.

4. **Remove departed members** with `DELETE /v1/organizations/users/{user_id}`, which also releases their seats. Leave out anyone whose role is `owner`, `membership_admin` or `primary_owner`. Those administrative roles are assigned in claude.ai organization settings, and the API can neither modify nor remove the people who hold them.

5. **Pace the calls.** The reads and deletions above draw on one shared allowance of 100 requests per minute for the organization. Creating the new team's invites falls under a separate limit of 1,200 requests per hour. Exceeding either one returns 429 Too Many Requests.

The listing step needs a key with the `read:members` scope, and the deletions need `write:members`.